**Questions and Answers: Threads Insights - Automations.app**

*Where is this plugin listed, and what does its tier mean?*

Threads Insights - Automations.app, a plugin of Threads analytics skills, is filed in the Claude marketplace under Marketing and Websites. It carries the Verified developer tier, which indicates that Anthropic has verified the identity of the developer.

*How many skills come with it?*

There are six skills, each a named part of the plugin with its own task: `threads-account-audit`, `threads-api-readiness`, `threads-audience-demographics`, `threads-content-experiments`, `threads-conversation-quality` and `threads-discovery-sources`.

*Which skill covers the audience, and does it show individual people?*

Audience questions belong to `threads-audience-demographics`. The plugin's listing says it interprets available aggregate Threads audience locations or demographic breakdowns "without exposing individual data." The word "available" matters as well, since the skill interprets the aggregate breakdowns that are on hand.

*Can the plugin help test content ideas?*

Yes, through `threads-content-experiments`. The listing describes its task as follows: "Design a bounded organic Threads test for hooks, topics, formats or calls to action." The test it designs is therefore limited in scope and organic, and it addresses those four elements of content.

*How do those two skills differ?*

The demographics skill reads audience breakdowns that already exist, while the experiments skill designs a test that has yet to be run.